An on-call engineer at a weather-data company suspects that one of the team's agent deployments is starting more sessions than expected. His script downloads every session and discards those that came from elsewhere, which wastes many requests.

The Claude API can do that narrowing on the request itself. List Sessions (`GET /v1/sessions`), part of the Managed Agents beta, has an optional string query parameter, `deployment_id`, that filters the list to sessions created by that deployment ID. He passes the suspect deployment's ID and receives only the sessions it created:

```bash
curl "https://api.anthropic.com/v1/sessions?deployment_id=$DEPLOYMENT_ID" \
    -H 'anthropic-version: 2026-10-21' \
    -H 'anthropic-beta: managed-agents-2026-04-01' \
    -H "Authorization: Bearer $ANTHROPIC_API_KEY"
```

This differs from `agent_id`, which selects sessions by the agent they were created with. Archived sessions are excluded by default, so a complete count needs `include_archived=true` as well.